**Which part of the Go client holds an agent's past revisions?**

*I've been scrolling through `client.Beta.Agents` and can't tell where the older definitions of my Claude Managed Agents agent are kept. Pointer, please?*

Go one level deeper, into the `Versions` sub-resource. In the Anthropic Go SDK the call is:

```go
iter := client.Beta.Agents.Versions.ListAutoPaging(ctx, agent.ID, anthropic.BetaAgentVersionListParams{})
```

After the context come two arguments: the ID of the agent whose history you want, and a params struct that can be left empty. What you get back is an auto-paging iterator, meaning it moves through the pages of results for you and covers all versions of that agent. Loop on `iter.Next()`, take each version from `iter.Current()`, and check `iter.Err()` when the loop finishes.